**Reviewing and removing files in the Claude Files API**

Two housekeeping jobs come up when working with files in the Claude API, for instance after Agent Skills have generated documents: seeing which files exist and getting rid of one. For the overview, loop over all files and read each name and creation time. For removal, supply the identifier of the file. In Python with the Anthropic SDK:

```python
client = anthropic.Anthropic()

for file in client.files.list():
    print(file.filename, file.created_at)

client.files.delete(file_id="file_011CNha8iCJcU1wXNR6q4V8w")
```

Enumeration is done by `client.files.list()`, and deletion by `client.files.delete`.